**Code review: an unattended job on Claude Managed Agents, Ruby SDK**

The pull request runs an open-ended agent with nobody watching, using the `client.beta` methods of the Ruby SDK. Its toolset sets the `auto` permission policy, meaning tool calls can pause for approval. The submitted code sends a `user.message` event, then opens the stream, then handles pauses:

```ruby
client.beta.sessions.events.send_(
  session.id,
  events: [{type: "user.message", content: [{type: "text", text: "Review the auth module"}]}]
)
stream = client.beta.sessions.events.stream_events(session.id)

stream.each do |event|
  case event.type
  in :"agent.tool_use" | :"agent.mcp_tool_use"
    if event.evaluated_permission == :ask
      client.beta.sessions.events.send_(
        session.id,
        events: [{type: "user.tool_confirmation", tool_use_id: event.id, result: "allow"}]
      )
    end
  else
    # ignore other event types
  end
end
```

The agent's `agent_toolset_20260401` entry contains:

```ruby
configs: [
  {name: "web_fetch", enabled: true},
  {name: "web_search", enabled: true}
]
```

**Comment 1, blocking.** `result: "allow"` approves every pause without exception, which is never correct. Since no one supervises this job, send `"deny"`.

**Comment 2, blocking.** Move `stream_events` above the first `send_`. Events from before the stream opened are not delivered on it.

**Comment 3.** Nothing in the job description calls for the web, and open-ended agents keep these tools off. Set `enabled: false` for both.

**Comment 4.** The loop has no exit. Break on `:"session.status_terminated"`, and on `:"session.status_idle"` unless `event.stop_reason.type` is `:requires_action`.

**Fine as written.** `send_` has its trailing underscore, and the message payload is shaped correctly.